Dropping OkHttp entirely from a Java project that calls the Claude API takes three steps with the Anthropic Java SDK. First, the build file lists `anthropic-java-core` where it used to list `anthropic-java`, since the core artifact has no OkHttp dependency. Second, the team writes its own HTTP class, which must implement the SDK's `HttpClient` interface. Third, that new class is used to construct the client, which is either `AnthropicClientImpl` or its asynchronous counterpart, `AnthropicClientAsyncImpl`.